A DevOps engineer at a fintech startup keeps all desktop settings as files in version control and doesn't want to click through a form to give Claude access to Microsoft 365.

Claude Desktop on 3P accepts the local Microsoft 365 connector directly in JSON or a plist. She adds an entry to `managedMcpServers` with the `server` field set to `microsoft365`:

```json
{
  "name": "Microsoft 365",
  "server": "microsoft365",
  "tenantId": "DIRECTORY_TENANT_ID",
  "clientId": "APPLICATION_CLIENT_ID_FROM_STEP_1"
}
```

The placeholders need real values. `tenantId` is the Directory (tenant) ID, and `clientId` is the Application (client) ID of the Entra app registered for local mode, never the remote connector's app. All four fields are required. She leaves out `url`, `transport`, and `command`, because an entry that mixes any of them with `server` is rejected.